**No `claude` processes running, so I can delete the old version from the share. Correct?**

*I checked the process list on my box before cleaning up old Claude Code versions on our network storage. Seems safe enough?*

That check only covers the machine you ran it on. A machine can't see processes on other machines, so an empty list tells you nothing about sessions elsewhere that use the same shared files. Delete an old Claude Code version from network storage only when no machine can still be running it. A session reads parts of its executable from disk throughout its work, so removing the file crashes it, and on Linux the user's shell shows `Bus error`.